**Q: Our plugin marketplace is in a private repo. Is there a special command or a login prompt in Claude Code for that?**

Neither. A private marketplace, meaning one whose repository needs credentials to clone, whether on GitHub or another git host, is added exactly like a public one. In a session:

```text
/plugin marketplace add your-org/plugins
```

From the shell, `claude plugin marketplace add` does the same job. Claude Code clones with whatever git credentials your machine already has and never prompts for them, so HTTPS or SSH access must be working beforehand. Those credentials are also the ones used later by `/plugin install`, `/plugin marketplace update`, and `claude plugin update`.